Priya, a backend developer, starts the server that lets her reach her laptop's Claude Code sessions from her phone. At startup it reports a mode she didn't request today, and she wants a different one for this afternoon only.

The server is Claude Code Remote Control, started with `claude remote-control`. A `Spawn mode` line that includes `saved for this folder` means the server is starting in a spawn mode, `same-dir` or `worktree`, saved earlier for this project. To use a different mode for one run, she passes `--spawn <mode>`:

```bash
claude remote-control --spawn worktree
```

She should avoid pressing `w` in the server's terminal during that run, because Claude Code keeps the mode she switches to. Remote Control is available on Pro, Max, Ultra, Team, and Enterprise plans, and API keys are not supported.